**How to start a nonprofit's AI use policy for Claude**

These steps are for the admin who runs a nonprofit's Claude settings on the Team or Enterprise plan and holds the Owner or Primary Owner role.

1. **Ask staff before drafting.** Leadership and staff usually see AI use differently. A short check-in closes most of that gap and supplies raw material for the policy. Build it as an anonymous form.

2. **Send it out.** On Team, the form goes to all staff. On Enterprise, it goes through team leads. Say that there are no wrong answers, and allow 3-4 days for replies.

3. **Use these questions:**
   - What are you already using AI for at work, if anything?
   - What would you want to use it for if you knew it was OK?
   - What type of data do you want to use with AI?
   - Anything else you'd like to share? (optional)

4. **Narrow the scope.** Begin where the need is clearest: one program team, one type of data, or one connector (a link that lets Claude read from another system, such as Google Drive). Extend the policy as staff bring new use cases and as Claude changes. Waiting for a single comprehensive policy is how organizations stall, and the next product update would reopen it anyway.

5. **Make six decisions with your signer.** The signer is the person who will sign the policy, which on Team is whoever leads the organization. Each decision becomes one short section.

6. **Write the purpose first.** The opening decision is why the organization uses AI. Frame it around the time AI gives back to staff.